**Q: We run Claude Enterprise, and my understanding is that the Compliance API reaches more than chat messages, so uploaded files and projects are covered too. Have I got that right?**

Yes. Conversation content is one of two types of data that the Claude Compliance API provides to enterprise security and compliance teams, and it includes chats, uploaded files and projects. This content comes from Claude Enterprise. In its May 21, 2026 announcement, Anthropic gave the purpose: admin teams can apply to Claude the same security, monitoring and DLP (data loss prevention) policies that they already use for other workplace applications. The API's other data type, activity events, covers both Claude Enterprise and the Claude Platform.